**What ends a Developer API key's life on Claude Platform**

A Developer API key is the secret, created in the Claude Console, that accompanies requests to Claude. Three properties decide when it stops working: its type, its scope, and its expiration.

*Type.* Each type depends on something else continuing to exist.

| Type | Acts as | Stops working when |
| --- | --- | --- |
| Personal key | You, with your roles | You leave or are removed from the organization |
| Service account key | A service account | The service account is archived |
| Workspace key (legacy) | No one | The workspace it was created in is archived |

The first two are bound to an identity, so neither outlasts its owner. The workspace key has no such owner and works only in its original workspace. New integrations should choose a personal or service account key.

*Scope.* Personal and service account keys are scoped either to one workspace or to the organization. A key scoped to one workspace is usable only there, and it gains two more ending events: its owner losing access to that workspace, and the workspace being archived. A key scoped to the organization reaches the workspaces where its owner's role allows API use, whether the owner is a person or a service account. Because several workspaces are possible, each Claude API request must say which one it is for.

*Expiration.* Once a key's expiration passes, requests that carry it get a 401 `authentication_error`. Nothing reactivates an expired key. It can only be deleted, and access returns when you create a new one.